# Troubleshooting: reading exceptions from `claude-agent-sdk`

These entries apply to the Python Agent SDK. Every exception below inherits from `ClaudeSDKError`, so a broad handler for that base class hides which one occurred. Log the concrete class name first.

## Symptom: `CLIConnectionError`

The SDK could not connect to Claude Code. Check whether the exception is actually `CLINotFoundError`, a subclass raised when the Claude Code CLI is missing or cannot be located.

## Symptom: `CLIJSONDecodeError`

Malformed JSON is one explanation, but not the only one. The SDK raises the same exception when one message from the CLI exceeds `max_buffer_size`, a limit that can be raised. Look at the two attributes: `line` holds the line that failed to parse, and `original_error` holds the original JSON decode exception.

```python
def report_decode_failure(err: CLIJSONDecodeError) -> None:
    print(err.line)
    print(err.original_error)
```

## Symptom: `ResultError` with little in its message

This exception, available from SDK version 0.2.140, means the Claude Code process exited after the run produced an error result message. The useful detail sits in attributes that mirror that message, so matching on the exception text is unnecessary.

| Attribute | Type | Note |
| :- | :- | :- |
| `subtype` | `str \| None` | for example `"error_max_turns"` or `"error_during_execution"` |
| `errors` | `list[str]` | empty when the message reported none |
| `result` | `str \| None` | |
| `api_error_status` | `int \| None` | |
| `terminal_reason` | `str \| None` | for example `"max_turns"` or `"api_error"` |
| `session_id` | `str \| None` | |
| `data` | `dict[str, Any]` | the raw result message payload |

An empty `errors` list only means the message listed none, so read the other attributes as well.